Marcus is a consultant who builds admin tooling for several clients that use Claude. One client, a small design studio, asks whether he can write the same group-lookup script he built for a large bank, which fetches a staff group by its ID.

Before writing any code, Marcus needs to confirm what kind of organization the studio has. The bank's script relies on the RBAC Groups API of the Claude API, specifically the Get RBAC Group endpoint at `GET /v1/organizations/rbac_groups/{rbac_group_id}`. That whole API, this endpoint included, is available only to Claude Enterprise organizations. If the studio is a Claude Enterprise organization, the script can be reused with the studio's own API key and group IDs. If it is not, the RBAC Groups API is unavailable to it.